When an upgrade of self-hosted Claude Managed Agents is rolled back, the previous release may refuse to run against the migrated database. The remedy is to swap in a backup as the deployment's database and start the release that produced that backup. This procedure is called restoring a database backup. It isn't limited to rollbacks: an operator who stays on one release can follow the same steps, reading both "old release" and "new release" as the one currently running.